Claude tool use, applied to a weather query, involves four messages between the developer's server and Claude. The initial request carries the user's question plus details on how to retrieve current weather data. Claude recognizes that it needs current weather information and asks the server to get it. The server calls a weather API, retrieves the live data and sends it back. Claude then combines the original question with the fresh data to give an accurate, current response. The Claude with Amazon Bedrock course in Claude Academy uses this example to illustrate the flow.